A product manager at an online tutoring company is scoping a Windows meeting app. Tutors want to message the whole class or one student, bold a key term, share a worksheet and keep replies grouped under a question. He needs to know whether one part of Zoom's toolkit covers all of that.

According to the Windows chat example in the partner-built Zoom plugin for Claude (GitHub repository anthropics/knowledge-work-plugins), it does. The Zoom Meeting SDK provides its chat API through the `IMeetingChatController` interface. With it an app can send messages to all participants or to specific users, and receive incoming chat messages. It can apply rich text formatting, listed as bold, italic, links and colors. It also handles file transfers and supports threaded conversations. Each of the tutors' four requests matches one of those listed capabilities.